**I'm reviewing a PR that changes the `thinking` config across all our Claude API calls to save money. Anything to flag?**

Flag that it may break requests outright. Some current Claude models reject a disabled or budgeted `thinking` configuration with a 400 error, so a blanket change can work on one model and fail on another. Ask the author to check each target model's thinking and effort rules before touching `thinking` at all. If the goal is shorter reasoning, the right control is the effort parameter, `output_config.effort`, set to a level that the model accepts with the `thinking` setting your code sends. Lowering `max_tokens` isn't a substitute either, since it only truncates the response.